`spend_summary` is a live object on each pending spend limit increase request in the Claude Enterprise Spend Limits API. It holds the requester's current effective `amount` (the cap that applies to them) and their `period_to_date_spend`. The request also names the requester in `actor.user_id`. These fields are enough to approve or deny without a separate lookup. In the Python SDK, pending requests are listed like this:

```python
client = anthropic.Anthropic()

increase_requests = client.beta.organization.spend_limits.increase_requests.list(
    status=["pending"], limit=100
)

for increase_request in increase_requests:
    print(f"{increase_request.id}: {increase_request.status}")
```